Linked billing leaves the choice of payer to the product, one request at a time. A product built on the Claude API decides on each request who pays. There is a restriction: the product may bill a customer only for requests that this customer directs. Anthropic announced linked billing in beta on November 17, 2026, as a way to bill usage to a customer's Claude Platform organization.